**Interference torts in the litigation-legal plugin's element library**

Three templates in the claim-chart skill of Anthropic's litigation-legal plugin turn on a defendant's interference with something the plaintiff holds: a contract, an expected economic benefit, or a chattel. Each is a baseline list that yields to the pattern jury instruction or statute of the user's jurisdiction.

Tortious interference with contract is drawn from Restatement (Second) of Torts § 766 and CACI 2201, CACI being California's pattern jury instructions. The claim begins with a valid contract between the plaintiff and a third party. The remaining four elements are the defendant's knowledge of that contract, intentional acts designed to induce breach or disruption, an actual breach or disruption, and damages.

Tortious interference with prospective economic advantage, based on § 766B of the same Restatement, follows a parallel five-part shape. In place of a contract, it starts from an economic relationship with probability of future economic benefit. The defendant must know of the relationship, and its acts must be intentional, designed to disrupt, and wrongful, meaning independently tortious or unlawful. Actual disruption and damages complete the list. The template cautions that California and several other states require the interfering conduct to be "independently wrongful", which it explains as a separate wrongful act beyond the interference itself.

Trespass to chattels is shorter, with three elements taken from §§ 217 and 218. The plaintiff needs a possessory interest in the chattel, and the defendant must have intentionally interfered with the plaintiff's use or possession. The third element is actual damage, which the template describes as dispossession, impairment of condition, or deprivation of use.